A brand manager likes the idea of fresh ad versions based on results but fears waking up to find something published that nobody on his team saw. Runway Ads, Runway's agent connected to a brand's ad accounts, keeps approval with people: nothing goes live until the brand's team approves it. Before that point, Claude reads the performance data and the existing creative to see which hooks, formats and messages are working, then makes new variants grounded in them. After publication, each ad is measured. Anthropic's case study on Runway describes the effect of this loop: the more ads a brand runs, the better the agent knows what works.